**Does a Managed Agents deployment have an `agent_id` string I can read to see which agent it uses?**

The agent reference is a nested object named `agent`. In the Claude Managed Agents beta, a deployment object gives the agent's `id` (prefixed `agent_`), `type: "agent"` and a numeric `version`. The environment is referenced by the string `environment_id` (prefixed `env_`), and vaults by the `vault_ids` array, whose IDs are prefixed `vlt_`. These are the relevant fields from a deployment returned by the Claude API:

```json
{
  "agent": {
    "id": "agent_011CZkYpogX7uDKUyvBTophP",
    "type": "agent",
    "version": 1
  },
  "environment_id": "env_011CZkZ9X2dpNyB7HsEFoRfW",
  "vault_ids": ["vlt_011CZkZDLs7fYzm1hXNPeRjv"]
}
```

To find the agent's ID, read `agent.id`, and check `agent.version` for its version number.